**`added` in `McpSetServersResult`**

`added`, part of the `McpSetServersResult` returned by the TypeScript Agent SDK's `setMcpServers()`, names the MCP servers Claude Code added or replaced, whether or not they connected. A server that failed to connect is listed in both `added` and `errors`, with the failure text under `errors`, and `mcpServerStatus()` shows a `failed` row for it. Before Claude Code v2.1.257, a server whose connection attempt threw was reported only under `errors`.

```typescript
function addedWithoutError(result: McpSetServersResult) {
  return result.added.filter((name) => !(name in result.errors));
}
```